**Does the runtime change when a server is added by URL?**

Transport, authentication and the underlying MCP infrastructure stay the same whether an MCP server is listed in Anthropic's directory or added to Claude by URL. What varies is whether Anthropic reviews it, how people find it, how it is distributed, and certain features like file transfers. Developers who ship an MCP App should expect one runtime difference and plan around it: the app's views may lose some device features in the by-URL case. That case is the custom connector, and the listed one is the directory connector.